zoomapps-sample-js is one of Zoom's official sample repositories for Zoom Apps. The migration guide in the Zoom plugin's zoom-apps-sdk skill, found in the GitHub repository anthropics/knowledge-work-plugins, records that it uses `@zoom/appssdk` ^0.16.26, gives its status as "Current" and notes it as the "Best reference". Of the five official samples that the guide compares, it is the only one with that status.